**We're about to put Claude in front of our support queue to route tickets. How do we decide ahead of time whether it's working?**

Sit down with your support team before launch and agree on success criteria that carry measurable benchmarks, thresholds and goals. The candidates fall into two groups. One group is specific to routing with an LLM such as Claude: classification consistency, adaptation speed, multilingual handling, edge case handling, bias mitigation, prompt efficiency and an explainability score. The second group is useful for any routing system, with or without an LLM: routing accuracy, time-to-assignment, rerouting rate, first-contact resolution rate, average handling time, customer satisfaction (CSAT) scores, escalation rate, agent productivity, self-service deflection rate and cost per ticket.